A failing message is the visible sign that a referenced file in the Claude Files API has passed its expiry. A developer might conclude from the failure that deletion is assured, but the expiry feature is no guaranteed-deletion control. Anyone planning to depend on it for data handling should first read the File expiration section of `https://platform.claude.com/docs/en/build-with-claude/files.md`. In the Claude Java SDK (2.56.0 or later, no beta header), the setting in question is `expiresInSeconds` on `FileUploadParams`.